Halfway through a long document-sorting job, Kwame, an archivist who writes his own scripts, wants to give his running agent a new system-level instruction without starting over.

In Claude Managed Agents, communication with a running session happens through events, which flow both ways. The client sends `user.*` and `system.*` events. The event Kwame has in mind is `system.message`, and it comes with a condition: sending `system.message` in the middle of a session only works on a short list of newer models. The file cma-primitives.md in the anthropics/launch-your-agent repository lists this among the product's notable constraints.

Because the model is part of the agent's configuration, Kwame should check whether his agent's model is on that list before building his workflow around the event. That file treats the live public docs as the final authority.